A `resources/list` request in the Model Context Protocol (MCP) 2026-07-28 schema asks a server for its resources. The example below places the protocol version, client info and client capabilities in `params._meta`, each under a key that begins with `io.modelcontextprotocol/`. Here the client is `ExampleClient` version `1.0.0`, and its capabilities object is empty.

```json
{
  "jsonrpc": "2.0",
  "id": "list-resources-example",
  "method": "resources/list",
  "params": {
    "_meta": {
      "io.modelcontextprotocol/protocolVersion": "2026-07-28",
      "io.modelcontextprotocol/clientInfo": {
        "name": "ExampleClient",
        "version": "1.0.0"
      },
      "io.modelcontextprotocol/clientCapabilities": {}
    }
  }
}
```